**How do I pick up yesterday's Claude Code conversation but have it run in the background?**

Pass the conversation's full session ID to `--resume` and add `--bg` with a prompt:

```bash
claude --resume 1f0e2c9a-6d0b-4c11-9f39-2a77c1d4e8b5 --bg "pick up where you left off and finish the migration"
```

On Claude Code v2.1.257 or later, one of two things happens. The session may continue under the same ID, in which case `claude agents` (agent view, a research-preview screen) shows one row for it. Otherwise Claude Code starts a copy under a new ID and prints a `note:` line explaining why it couldn't continue in place. Use the full ID, because resuming by name or file path with `--bg` always starts a copy.